**Cost tracker undercounts after enabling compaction**

*Q: Our cost dashboard has always read `usage.input_tokens` and `usage.output_tokens` from Claude API responses. Since enabling threshold compaction, it shows less than we're billed. What are we missing?*

The top-level fields leave out compaction usage. With threshold compaction (beta header `compact-2026-01-12`), they sum only the non-compaction iterations, so the step that writes the summary is absent:

```json
{
  "usage": {
    "input_tokens": 23000,
    "output_tokens": 1000,
    "iterations": [
      { "type": "compaction", "input_tokens": 180000, "output_tokens": 3500 },
      { "type": "message", "input_tokens": 23000, "output_tokens": 1000 }
    ]
  }
}
```

Your dashboard would record 23,000 input and 1,000 output tokens for this response, while the `compaction` iteration consumed another 180,000 input and 3,500 output tokens. To get the total consumed and billed for a request, sum across every entry in `usage.iterations`.